**Q: We run the Claude apps gateway behind a reverse proxy and want real client IPs in the audit trail. Can I just put our whole office network in `trusted_proxies`?**

Not if developers connect from that network. The optional `listen.trusted_proxies` field in the Claude apps gateway's `gateway.yaml` takes CIDRs or IPs of frontends, and it must not contain any address or range developers connect from. Once set, the gateway trusts `X-Forwarded-For` only from those peers and records the real client IP for per-IP rate limiting and audit. List a frontend only when the last `X-Forwarded-For` entry it passes on is one no developer wrote. A proxy that appends the address of each connection it receives qualifies, while one that forwards the header as developers send it does not.